# Test plan for a parser of Claude Messages API stream events

These four unit tests cover a parser that consumes the server-sent events returned by a streamed Claude Messages API request.

**Test 1: framing.** Feed the parser an `event:` line followed by a `data:` line. Assert that it returns the event's name and the decoded JSON, since every event in the stream has both parts.

```sse
event: content_block_stop
data: {"type": "content_block_stop", "index": 0}
```

**Test 2: ordering.** Replay a complete stream. Assert that the first event is `message_start` and that the `Message` inside it has empty `content`. Content block events come next, then at least one `message_delta`, then exactly one `message_stop`. Include a fixture with two `message_delta` events, because more than one is allowed.

**Test 3: stop reason and usage.** Supply this payload:

```json
{"type": "message_delta", "delta": {"stop_reason": "end_turn", "stop_sequence": null}, "usage": {"output_tokens": 15}}
```

Assert that the parser reads `stop_reason` and `stop_sequence` from `delta`. Then precede it with a `message_delta` that reports 9 output tokens and assert that the recorded figure is 15, not 24. The counts in this event's `usage` field are cumulative, so a later value replaces an earlier one.

**Test 4: tool input fragments.** A `tool_use` block, which is Claude's request to call a tool, streams its input as partial JSON strings:

```json
{"type": "content_block_delta", "index": 1, "delta": {"type": "input_json_delta", "partial_json": "{\"location\": \"San Fra"}}
```

Assert that the parser stores `partial_json` as a string and raises no error, even though this fragment is not a complete object.